**Q: Small Business plugin, build-connector skill: what's the very first lookup, and what happens on a miss?**

The first step in the skill's `discovery.md` is a `ToolSearch` call, which checks whether Claude can already reach the tool through a connector. The query is the exact product name:

```
ToolSearch({query: "ServiceTrade", max_results: 5})
```

If nothing relevant comes back, the skill in Anthropic's plugin has Claude retry once, swapping the brand name for the vendor's category, for example `"field service management"`. Only one retry is called for. When that also comes up empty, the file sends Claude to the MCP Registry to see whether an MCP server for the tool exists anywhere in the open ecosystem.